**Showing Claude sample results inside an Agent Skill**

For some tasks, good output depends on Claude having seen what good output looks like. An author of an Agent Skill, the instruction set Claude reads on Claude Platform when it becomes relevant, can meet that need by pairing sample inputs with their ideal outputs. The technique carries over from ordinary prompting. Descriptions alone convey style and level of detail less clearly than such pairs do. Skill authoring lists this approach among its common patterns under the name examples pattern.